Picking up a work item, acknowledging it, sending heartbeats, posting results and stopping it are the jobs of a worker in a self-hosted environment on Claude Platform on AWS. The worker polls with `GET /v1/environments/{id}/work/poll` and then uses `POST /v1/environments/{id}/work/{work_id}` plus that path's `/ack`, `/heartbeat` and `/stop` routes. A single AWS IAM action, `ProcessEnvironmentWork` (service prefix `aws-external-anthropic`), covers all of these calls. Attaching the `AnthropicSelfHostedEnvironmentAccess` managed policy supplies it. Keep the grant limited to principals that actually run self-hosted environment workers.